**Why a Claude Tag session can still write after you revoke a repository**

A Claude Tag session may keep writing to a repository that you removed from one Bundle, or whose list you cleared. Write access from any one of the session's Bundles is sufficient, and a read-only grant on another doesn't cancel it. The remaining grant may come from a Bundle that Claude Tag manages, for example the channel's own Bundle. Content that a running session copied earlier stays with it too. Both limits apply to removals made with Update Bundle Repositories in the beta Claude Tag API, available only to Claude Enterprise organizations.